An alert lands in the queue of a junior risk officer: one portfolio is nearly over its allowed exposure. She has to work out which trades pushed it there, judge how much it matters, and write something up for her manager.

Anthropic's guide "The AI investment firm" covers this work under investigating limit breaches, and it divides the labour three ways. A program checks the firm's positions against each risk limit and flags any breach or near-breach, so the detection itself is done by code. Claude then takes each flag and does three things: it identifies the trades that caused the flag, gives a first view of how serious it is, and drafts the escalation. The risk manager comes last and reviews that draft. Because near-breaches are flagged as well as actual breaches, her alert would go through the same steps.